**Q: I send screenshots to Claude at whatever size they were captured. Could that be slowing down the start of the response?**

It could. On the Claude API, every uncached input token adds to time to first token (TTFT), the wait before the reply begins, and sending images at the resolution the task needs is one of the ways to trim input tokens. If your screenshots carry more resolution than the job calls for, sizing them down gives the model less to read.

The target is what the task needs, which may not be the smallest size possible. Resizing changes what the model sees, so run your eval to confirm that answers stay correct, and time the calls. If your wait is dominated by long output, expect the smaller input mostly to save cost.